**Archive Agent URL on Google Cloud (Anthropic managed)**

On Google Cloud (Anthropic managed), the beta Archive Agent endpoint archives a Managed Agents agent when it receives a POST at this URL:

```
https://claude.googleapis.com/v1/projects/$ANTHROPIC_GOOGLE_CLOUD_PROJECT/locations/global/workspaces/$ANTHROPIC_GOOGLE_CLOUD_WORKSPACE_ID/invoke/v1/agents/$AGENT_ID/archive
```

The project and the workspace ID are both segments of the path, the location segment is `global`, and the regular route `/v1/agents/{agent_id}/archive` follows `/invoke`.